**Formatting selected text with buttons but no mouse in Claude Docs**

After highlighting some words in Claude Docs, you can operate the formatting buttons entirely from the keyboard. Arrowing left or right steps from button to button, Home and End skip to either end, Space or Return (the Enter key on Windows) activates one, and the Down arrow expands a drop-down. Tab returns you to the text, as does Escape. All of this happens in the formatting toolbar, which Cmd+F6 (Ctrl+F6 on Windows) moves you to once text is selected.